A `CLAUDE_CODE_PROCESS_WRAPPER` launcher (Claude Code v2.1.208 or later, ignored on Windows) receives its own arguments first, followed by the Claude Code command. It removes its own and passes the rest to `exec` as they arrived, without reordering, absorbing or adding any. For the value `/opt/corp/launcher --profile cc`:

```bash
#!/bin/sh
if [ "$1" = "--profile" ]; then
  profile="$2"
  shift 2
fi
# Your organization's setup for "$profile".
exec "$@"
```

The script also can't depend on argument spelling. A flag's value may come as `--flag value` or `--flag=value`, and the form can change between versions.